A grant-making foundation receives hundreds of applications per round. Its developer has written a script that loops over them, calls an agent for each and stitches the summaries together, and he would like to retire it.

Dynamic workflows in Claude Managed Agents (beta) replace that script. The agent writes a workflow, a program that runs many agents in phases and combines what they return, and the server runs it in the background. To turn the feature on, he sets the agent's `multiagent` field to:

```json
{"type": "multiagent_20261001", "workflows": {"type": "enabled"}}
```

Workflows default to enabled on the `multiagent_20261001` type, but writing the member out explicitly is recommended. The type needs the `managed-agents-2026-04-01` beta header, which the SDK sets automatically on `client.beta.agents` calls. Amazon Bedrock takes only the older `coordinator` type, which can't start workflow runs. He also adds a `system` prompt line saying when to start a run.